**Which part of a Claude customer support bot would push me toward adding retrieval?**

The product information task is the one to examine. Anthropic's customer support agent guide notes, in its car insurance example, that providing information about electric vehicle coverage requires Claude to have the necessary information in its context. That requirement might imply that a RAG integration is necessary. RAG stands for retrieval-augmented generation, an approach that retrieves relevant material and supplies it to the model for its answer.

Note the "might." The firm requirement is that the product details reach Claude's context, and RAG is a possible means of meeting it rather than a mandatory component of every support chatbot.